**Search results that won't carry over to another organization**

A consultant works for two clients, each with its own organization on the Claude API. She gathered web research in a Claude Code conversation under the first client's gateway and then tries to continue that history under the second. The request comes back with a 400 such as ``Invalid `encrypted_content` in `search_result` block``.

Results from the Claude API's hosted web search tool include encrypted fields that only the API can read. When a request replays content that the API can't decrypt, the API refuses it, and content produced for a different organization is one such case.

From v2.1.282, Claude Code responds to the web search wordings by leaving out the search calls, results and citations and retrying once. If the error persists for her, `/rewind` returns to a checkpoint before the turn that added the content, and `/clear` starts a conversation without it.